**Can I predict a promote rejection before sending it?**

*Rather than catching errors, I want a preflight check in my Claude Enterprise plugin release script. Content scanning is on.*

Fetch the version with `GET /v1/organizations/plugins/{plugin_id}/versions/{version}` and map its `content_scan` to what the Plugins API does with a request to serve it:

- `null`, or `status` `completed` with `assessment` `pass` or `warn`: allowed.
- `status` `processing`: `409 scan_pending`.
- `status` `completed` with `assessment` `fail` or `unknown`: `400 scan_failed`.
- `status` `errored` with any `reason` other than `scan_unavailable`: `400 scan_failed`.

An `unknown` assessment blocks the request just as `fail` does. One case cannot be predicted: with `errored` and `scan_unavailable`, the request checks the scan again and the result determines the response, so keep error handling for it.